For blinded trials, the clinical-trial-protocol skill in Anthropic's anthropics/healthcare repository has protocol Section 6.4 state who is blinded: participants, investigators, outcome assessors, data analysts. It also explains how blinding is achieved, for example with a matching placebo of identical appearance, identical packaging and masked labeling. Labels are blinded and carry the study ID and randomization number. Administration procedures are identical for all arms, and the protocol includes procedures to maintain blinding throughout the study.